Session context for a Snowflake SQL API v2 call is set with `database`, `schema`, `warehouse` and `role`; any left out take the user's defaults, and case matters only for objects created with a quoted lowercase name. Session parameters go in `parameters` as strings, bound values go in `bindings` as `{type, value}` entries under string keys starting at `"1"`, and `timeout` is also available. According to the snowflake-api skill in Anthropic's claude-tag-plugins repository, the required field is `statement`, holding a single SQL statement or `;`-separated ones with `MULTI_STATEMENT_COUNT`.

```json
"parameters": { "TIMEZONE": "UTC", "QUERY_TAG": "sql-api", "MULTI_STATEMENT_COUNT": "1" }
```